**Timeline: a workflow run that reaches its budget on Friday evening**

This scenario follows one workflow run in Claude Managed Agents, where dynamic workflows are in beta (header `managed-agents-2026-04-01`). A run is one execution of a program that the session's agent wrote to coordinate many agents. Here the agent set no lifetime, so the default of 24 hours applies.

**Friday 17:00.** The run starts. It carries no price of its own. Its agents' tokens are billed at each model's rates, like any other tokens in the session, and its model requests count toward the session's budget. A budget's amount is in cents, so "500" is $5.

**Friday 19:30.** The session reaches its budget and every open run pauses. Thirty threads are in the middle of a model request, and each completes the one it started, so spending can pass the budget by up to thirty requests. The session reports `idle` with `budget_reached`. It would report `requires_action` if a tool call were also waiting.

**Friday night.** Nobody responds. The pause doesn't stop the clock, and the run's lifetime keeps passing.

**Saturday 10:00, one outcome.** An operator raises the budget and the run resumes. Removing the budget would also work, and removal is the only fix when the session's usage includes a model with no list price. Neither action resumes a run that an interrupt also paused.

**Saturday 17:00, the other outcome.** Nobody acted, and the run ends with `timeout_error` while still paused.

In a real session the deadline may differ, because the agent can set another lifetime and no event reports the value it chose.